**Wording an error when the outcome is unknown**

Mei builds a `place_order` tool for a food delivery company's MCP server. When the ordering API times out, her draft error reads "Order failed." That statement may be false, since the API could have saved the order before going quiet, and another attempt could leave the customer with two dinners.

When an MCP tool that changes data can't tell whether the change went through, its error message should do three jobs. It says the change may or may not have happened, it tells Claude not to retry, and it asks Claude to have the person check. In the MCP Python SDK, Mei puts that wording in a `ToolError`, the exception that marks a result as failed:

```python
from mcp.server.mcpserver.exceptions import ToolError

raise ToolError(
    "The order may or may not have gone through. "
    "Do not retry or place another order. Ask the person to check."
)
```